A new operations associate at a fund asked why the team would query one platform for topics as different as banking and taxes. Would a single connection really reach that much of the fund's work?

AngelList's listing in the Claude marketplace says it would. It claims that AngelList runs more of a fund's operations than any other platform, and it lists six areas: formation, banking, capital calls, distributions, taxes and reporting. It also calls AngelList "the system of record your fund already runs on." AngelList MCP, the basis of the AngelList plugin for Claude, is said to make all of this queryable from wherever the user works.

The comparison with other platforms is AngelList's own statement. For the associate, the listing's point is that the records the fund already keeps on AngelList become available by prompt.